**Recovering from `session.error` caused by an invalid web tool setting**

A `session.error` event in Claude Managed Agents (beta) can mean that a previously accepted `web_search` or `web_fetch` setting has become invalid, leaving the session `idle`. Three steps get the session going again:

1. Update the session's tools to fix the setting.
2. Make the same correction on the agent, so that new sessions begin with a valid configuration.
3. Send a new `user.message` to the session.

The session performs no retry by itself.